A concert-discovery agent uses server tools to assemble weekend suggestions. Its error handling treats every missed retry discount the same way, by resending the identical request, which works on some days and never works on others.

Two different reasons from fallback credit explain the pattern. This Claude API beta (`fallback-credit-2026-07-01`) puts a token on a refusal so that a retry on another model doesn't pay to cache the conversation twice, and it reports the outcome in `usage.fallback_credit`. When `reason` is `temporarily_unavailable`, the token couldn't be checked, and sending the same request again is correct. When `reason` is `continuation_only`, server tools had run before the refusal and the retry didn't continue the response, so repeating it changes nothing. The agent has to add the refused `content` to the retry. Both fixes must happen within the token's 5-minute lifetime.